**Q: `events/stream` with bad arguments: does the stream open and then fail, or what?**

No stream opens. Under the MCP Events extension (SEP-3415, created 2026-10-05), an invalid push subscription gets an immediate JSON-RPC error response. The cases are `NotFound`, `Forbidden`, `InvalidParams` and `Unsupported`.

When the subscription is valid, the first thing the server sends is a confirmation, `notifications/events/active`. It carries `cursor` (the opaque position in the event feed), `truncated` (whether events were skipped) and the `heartbeatMs` interval the server granted:

```json
{"jsonrpc":"2.0","method":"notifications/events/active","params":{"cursor":"historyId_99840","truncated":false,"heartbeatMs":15000,"_meta":{"io.modelcontextprotocol/subscriptionId":1}}}
```

After that confirmation, events are delivered as notifications. So your client sees either an error up front or an `active` message followed by events.